Perf columns in the claude-api skill's full eval report viewer should each carry a non-trivial value. A perf column filled with `$0.000` or `0` means that the eval runner did not emit that field. This is one of the checks made on `report.html` before handover in the `/claude-api build-eval` workflow, and the report is rebuilt once the problem is fixed.